A backend engineer named Tomasz has cloned Anthropic DevRel's collection of Claude Code experiments and wants to study one reusable capability. He is unsure which file is the real thing and which is only explanation.

The `skills/` directory of the GitHub repository anthropics/claude-code-playground is organized as one folder per skill. Each folder contains two kinds of content:

- The skill itself, which is `SKILL.md` plus any supporting files.
- A README based on `_template/README.md`.

Tomasz therefore opens the folder of the skill he cares about, reads the README, and then reads `SKILL.md` along with whatever supporting files sit beside it. If he copies the skill elsewhere, those supporting files count as part of it. The repository is not an official Anthropic product, and its skills come as-is, without support or a guarantee that they still work.